**Retrospective: migrating a large codebase with a Claude agent**

Our migration agent ran on the Claude Messages API. These are the feature choices we settled on and the reasons.

For shell work we picked the bash tool, because later steps depended on earlier ones, and its bash session keeps state between the commands that Claude requests. Throwaway analysis scripts went to the code execution tool, which runs Python and Bash in a sandboxed container. Source changes used the text editor tool, the Anthropic-defined tool for viewing, creating and editing text files.

We deleted our own loop in favor of the SDK tool runner, which runs our tools when Claude calls them and passes the results back. It also provides a method for on-demand compaction, the feature that replaces earlier messages with a Claude-written summary at the application's request. The method sends that request once the current turn and its tool calls finish.

Two compaction variants were candidates. Keep-tail compaction retains the last few turns word for word after summarizing the older ones, and background compaction lets the conversation continue on full history until the summary is swapped in. We noted that thinking blocks in kept turns can stay valid on models with preserved thinking, subject to stated conditions.

For delivery, message streaming gave us output as server-sent events during generation. Message threads send only new messages on each request, which offers long-running agents a faster time to first token, especially in long conversations. Resumable Messages continues a long response from its stopping point with a resumption token. Our handler also checks `stop_reason`: the value `"refusal"` ends a stream that streaming classifiers stopped for a possible policy violation.